Isolation, timeouts, resource limits and a log of each command are safeguards to build around any shell that Claude drives. A container provides isolation, and so does a VM or a restricted user. These measures are needed because the text being executed was generated by a model and cannot be trusted. They apply to the commands that arrive through the bash tool, the Anthropic-defined, client-executed tool declared in the Claude API with type `bash_20250124`.